Next quarter, a ski-rental booking company will fold two AWS accounts into one and close the older account. Its engineer plans to give Claude an AWS KMS key from the old account today, then point Claude at a new key after the merger.

That plan fails with customer-managed encryption keys (CMEK), the feature that encrypts Claude data under your own key. Attaching a key to a Claude Platform workspace is final, and so is adding one to a Claude Enterprise organization. Neither product lets you detach the key or substitute a different one later.

Deleting the key is worse: Anthropic has no way to recover the data that it protects. The engineer should create the key in the AWS account that will survive, then attach or add that key from the start and keep it in existence.